**I'm porting a Claude API app from Python to Java. The Python version prints `message._request_id` after each successful call. Java has that on the message too, right?**

Java takes a different route. Your Python code works because that SDK puts the request ID on the top-level response object:

```python
client = anthropic.Anthropic()

message = client.messages.create(
    model="claude-sonnet-5",
    max_tokens=1024,
    messages=[{"role": "user", "content": "Hello, Claude"}],
)
print(f"Request ID: {message._request_id}")
```

The TypeScript SDK does the same with `_request_id`, and the Rust SDK offers `request_id()` on its top-level responses. The Java SDK exposes the ID of a successful request through its raw-response accessor, `.withRawResponse()`, which gives access to response headers. C#, Go, and PHP also use their raw-response accessors for this. The Ruby SDK differs from both groups and exposes the request ID through middleware.